An architecture firm's building-code assistant keeps a long cached conversation per project. Its code picks a reasoning depth for each request, lower for simple lookups and higher for tricky stairwell questions, by rewriting `output_config.effort` every time. The developer wants to keep that flexibility on Claude Fable 5.2 without giving up prompt cache hits.

Per-message effort does this. Effort is the parameter that controls how deeply Claude Fable 5.2 thinks. Instead of changing `output_config.effort` between requests, leave it alone and send a per-message effort `role: "system"` message at the point in the conversation where the level should change. Effort shifts partway through the conversation, and prompt cache hits aren't lost.

Two limits apply. Per-message effort is in beta, and it isn't on every platform, so confirm that the deployment's platform supports it before rewriting the code.